**`run: sequential` and `run: parallel` in Claude Approvals**

The `run` setting controls the order in which the classifiers read by a rule's overrides start. An override is an alternative verdict with its own `if` condition. With `run: sequential`, the default, an override's classifiers normally wait for the overrides above it. With `run: parallel`, they can all start at once, which can bill runs that no verdict needed. Claude Approvals is in public beta for Team and Enterprise plans.

```yaml
run: sequential
```